For a recruiting firm's market-mapping agent, a developer registered two versions of the helper-launching tool: a cautious one that waits to be asked and an eager one that acts freely. The code swaps them whenever the user changes settings.

A single tool can do both jobs. In Claude Platform's Python orchestration mode example, the description of the Workflow tool carries two rules. The opt-in rule permits use only when the user explicitly asks for a workflow or a system message confirms the mode is on. The standing consent tells the model to author and run a workflow for every substantive task without asking first, and it holds only while the mode is on.

Sending the exit notice restores per-request opt-in:

```python
MODE_EXIT = (
    "Orchestration mode is off. The Workflow tool's standard opt-in rule applies again."
)
```

It is a mid-conversation system message, so the model and platform must support that feature.